A furniture maker's developer copied a set of Anthropic addresses into the firewall in front of the service that vets Claude requests, planning to skip cryptographic checks. Some calls never reached the service.

He had copied the inbound ranges, which do not cover all the addresses used by Inference hooks (Claude Enterprise only). Calls to an AI security server come from two blocks within Anthropic's published outbound IP ranges, and these are the ones to allowlist:

```
160.79.104.0/21
153.61.216.0/21
```

The plan to drop verification is also flawed. Other Anthropic egress traffic leaves from the same blocks, so a matching address does not prove that a request is an Inference hooks delivery. The allowlist reduces exposure, and the server must still verify the `webhook-signature` header, an HMAC-SHA256 over `{webhook-id}.{webhook-timestamp}.{raw body bytes}`.